Suppose Claude has drawn a yearly chart and the user needs months, or a two-way comparison needs another entry. Writing "make the chart show monthly instead of yearly" or "add a third option to the comparison" in the same conversation is how to request the change, just as one would request an edit to a paragraph. Claude can then update or rebuild what it drew. This in-conversation iteration is part of custom visuals, in beta for Claude chat and Cowork on web and desktop.